**The timetable for Claude Desktop's August 2026 deprecations**

A hospital group's help desk lead was reviewing old tickets. She noticed that staff had reported a notice about outdated Claude Desktop settings in early October 2026, even though IT had switched such notices off in September.

The timetable explains it. Claude Desktop v1.40609.0 (2026-08-27) deprecated a set of managed configuration keys and value forms, and each was accepted until October 7, 2026, 12:00 PM Pacific Time. Two notices led up to that cut-off. An in-app warning appeared from September 10, 2026, and the boolean key `disableConfigDeprecationWarnings` could hide it. A final reminder appeared in the 24 hours before the cut-off, and that key could not hide it.

The October tickets came from the final reminder. Hiding the first warning did not extend the deadline, so any deprecated form still in the configuration needs rewriting.